**Q: Is adding a Claude re-ranking step a free win for my retriever, or is there a catch?**

There is a catch, and it is latency. LLM-based re-ranking sends the merged results of a hybrid search (vector plus BM25) to Claude, which reorders them by relevance to the user's question. Your retriever has to wait for Claude's response before it has the final order, so searches take longer. In return, search accuracy improves significantly, because the ordering draws on Claude's understanding of context and relevance. The Claude Academy course "Claude with Amazon Bedrock" presents this as the trade-off of the technique. To shorten the wait, give each text chunk a unique ID ahead of time and have Claude return only the IDs, which is much faster than copying entire sections.